`sharepoint_upload_file` and `sharepoint_update_file` are Anthropic's tools that let a server hosted by an organization accept files from Claude for OneDrive and SharePoint in Claude Desktop on 3P. A server in `managedMcpServers` with either tool qualifies, and so does the remote Microsoft 365 connector that Anthropic hosts. In version 20.10192.0 or later, with `mcpFileUploadsEnabled` set to `true`, Claude can save files of up to 10 MB each this way. A configuration where that key is already `true` gets the ability as soon as a device updates. The key doesn't work in HIPAA-ready organizations on the Enterprise Admin Console or in Code sessions on an SSH host.